**Worked Example: From an Export to an Experiment Plan with Instagram Insights – Automations.app**

Suppose that a marketer manages an Instagram professional account and holds an authorized export of its Instagram Insights analytics. She wants to know how the account is performing and what to try next. The Instagram Insights – Automations.app plugin from the Claude marketplace accepts this kind of input, because its nine skills work from authorized exports or from data already available in the user's host. The skills are read-only and serve reporting and experiments. The order below is one way to combine three of them.

**Step 1: check the data.** She starts with `instagram-insights-data-quality`. Validation of Instagram Insights exports is part of its job, along with authorized API fields, permissions, freshness and metric definitions. For her file, freshness and metric definitions bear on whether the figures are current and what each one counts.

**Step 2: review the account.** Next she turns to `instagram-insights-audit`, which audits the analytics of an Instagram professional account. The audit addresses reach, engagement, content performance and follower growth, which together answer her first question about how the account is performing.

**Step 3: plan the tests.** Her second question goes to `instagram-content-experiments`. This skill produces plans for experiments with Reels, Stories and carousels on Instagram, and it grounds those plans in Insights.

The three steps use both stated purposes of the plugin. Steps 1 and 2 support reporting on the account, and step 3 deals with experiments.